# Design note: optional Code features in Claude Desktop on 3P

Code, the embedded Claude Code interface in Claude Desktop on third-party (3P), has several features that extend a session's reach. Each has its own default and control.

**Remote sessions over SSH** let users run Code sessions on another machine. They remain off until an administrator allows hosts. The reason for this default is that a session can send the inference credential to the host.

**The iOS Simulator** is also off by default. Setting `iosSimulatorEnabled` to `true` shows the **iOS Simulator** pane and gives Claude tools to build iOS apps, launch them in the simulator, and tap and type in them. It works on Macs with macOS 15 or later and Xcode. The tools run outside the sandbox that Claude Desktop turns on, so `allowedEgressHosts`, `allowedWorkspaceFolders`, and `blockReadsOutsideWorkingDirectories` place no limits on them. A build executes the project's own scripts, and the simulator uses the Mac's network and can open files in the user's home folder.

**Mods** are code that runs outside the sandbox. Users can load their own, and administrators can stop user-installed mods from loading.

**Code Mode** is an experimental Claude Code feature in which Claude writes scripts that call its tools. The switch belongs to the user, and the feature stays off until a user enables it in their own Claude Code `settings.json` file. An administrator keeps it off by adding `REPL` to `disabledBuiltinTools`. A session already in Code Mode on an SSH host can nevertheless continue in it until the user archives or deletes that session.